# Code review: pushing a Claude plugin to GitHub

A teammate proposed these commands for publishing a plugin folder, `expense-reports`, as a rehearsal for listing a real plugin in Anthropic's directory. A plugin is a folder that packages skills, MCP connectors, commands, and agents. The teammate ran the commands from the parent folder, and the target repository is private.

```bash
git init -b main
git add .
git commit -m "Add the expense-reports plugin"
git remote add origin https://github.com/example-corp/expense-reports.git
git push -u origin main
```

**Working directory.** The five commands are right for an empty repository, but they belong inside the `expense-reports` folder. Run there, they place `.claude-plugin/`, `skills/`, and the other plugin files at the repository root. The name `example-corp/expense-reports` also needs replacing with our own repository.

**System files.** The commit includes a `.DS_Store` file, and validation blocks a plugin that contains one. The same block applies to `Thumbs.db`, `desktop.ini`, and `__MACOSX` entries. Please delete any of them from the plugin folder and list all four in `.gitignore` before `git add .` runs:

```text
.DS_Store
Thumbs.db
desktop.ini
__MACOSX
```

**Host.** The remote is on github.com, which is correct, because the directory reads plugins from repositories there.

**Visibility.** When we repeat this for the real plugin, its repository must be public before the listing goes live. Add that step to the release notes for the person who submits it.

Verdict: changes requested for the working directory and the system files.